**When project work needs another domain, a secret, or a tool**

Reaching common package registries takes no extra setup for a cloud thread in a Claude Code project (public beta), because the default configuration allows it. Three needs do call for a look at the setup: a domain beyond those registries, a secret, and a tool that doesn't come preinstalled. The place to look is the project's cloud environment, which determines what a cloud thread (a cloud-hosted worker session) can reach on the network, which environment variables and network secrets it has, and which tools are installed.